Roughly one of 20 metrics tested at p=0.05 will come out significant purely by chance. An analyst can respond by dividing the significance level, alpha, by the number of tests, known as the Bonferroni correction, or by stating how many tests were run. Searching through many segments before finding one that differs should be disclosed too. The statistical-analysis skill in the Data Analyst plugin from anthropics/knowledge-work-plugins gives Claude this guidance under the name multiple comparisons problem.